Which hostnames and ports does the install involve, and what settings apply if traffic passes through a forward proxy? A firewall administrator asked to prepare for an MCP tunnel in Claude Enterprise has to answer those questions, since an install has requirements in all three areas. Taken together they are the tunnel's network requirements, which are distinct from configuration, the topic that deals with proxy settings and chart values.